A rule meant to fire only on renewals needs more than `type_uid` `300403`. Among Open Cybersecurity Schema Framework (OCSF) 1.6.0 events mapped from the Anthropic Compliance API's `org_security_control_attestation_updated` activity, that value, along with `activity_id` `3` (Update), covers two `action` values, `changed` and `renewed`. The mapping preserves the original word for this reason. Have the rule also test the unchanged copy of `action`, stored at `unmapped.action`.